Findings from a TestDino audit are written to a local markdown file, for example `TEST-AUDIT.md`. Claude produces them by reviewing the local Playwright target with the help of the audit context that the TestDino MCP server returned in the previous step. The file name is an example rather than a fixed requirement. This review-and-write step is part of the preferred flow in `testdino-audit`, the audit skill of the TestDino plugin.